**One baseline or two for our cost spreadsheet?**

*Half our services run Claude Opus 4.8 and half run Claude Opus 5. For a Claude Fable 5.2 cost comparison, do I need separate per-token rates for each?*

A single row of rates covers both. Claude Opus 4.8 and Claude Opus 5 each cost $5 USD per million input tokens and $25 USD per million output tokens, and prompt cache reads on these two models cost $0.50 USD per million tokens. Don't copy that cache figure to other models, because cache read prices vary by model. On Claude Fable 5.2, cache reads are $0.20 USD per million tokens, input is $8 USD per million tokens, and output is $40 USD per million tokens.